**Q: I asked Claude to put a supporting quote before its JSON answer, and now my Python parser crashes. What broke?**

The response now begins with the quote in `<source>` tags, so the whole text is no longer valid JSON and `json.loads` on it fails. Parse only what follows the closing `</source>` tag:

```python
answer = json.loads(text.split("</source>")[-1])
```

Here `text` is the model's response text. Splitting on the closing tag and taking the last piece drops the quote and leaves the JSON.

Claude Academy's Introduction to Evals course uses this line with a prompt that also covers the empty case: when a document holds no supporting sentence, the prompt says to return `<source>none</source>`, then `null` for that field.